**`system_message_supported` can't be safely tested by flipping it**

`system_message_supported` controls whether sessions on a model accept `system.message` events on a self-hosted Claude Managed Agents server. Turning it on to see what happens is risky. If the inference provider refuses a message with the `system` role on that model, every later turn fails in any session that received the event. Setting the field back to `false` doesn't repair those sessions. Confirm the provider's support for the specific model first, then set `true` in its `models.settings` entry.